**`AZURE_CLIENT_ID` in an AKS pod**

`AZURE_CLIENT_ID` holds the client ID of the managed identity that an Azure Kubernetes Service (AKS) pod runs as under Entra Workload Identity. The `azure-workload-identity` webhook injects it. Its role is to identify the caller, so a Python token request to Microsoft Entra sends it in the `client_id` field:

```python
"client_id": os.environ["AZURE_CLIENT_ID"],
```

It is a different value from `<APP_ID>`, the client ID of the app registration that represents the Claude API audience. Neither ID may be used in place of the other.